An application that calls `POST /v1/messages` on the Claude API often needs to tell a finished answer from one that hit a limit, called a tool or was paused. The response states why it ended in `stop_reason`. A complete handler covers `end_turn`, `tool_use`, `stop_sequence`, `max_tokens`, `model_context_window_exceeded`, `pause_turn`, `refusal` and `schema_enforcement_failed`. Streaming clients meet one more case: in the `message_start` event the value is null, and that event is the only place where it is.